**The "Export data" button in Claude**

"Export data" is the button that starts an export of a Claude user's information and chat history. It is located under Settings > Privacy in the Claude web app and in Claude Desktop. Clicking it requests the export, and a download link arrives by email once processing is done. Claude for iOS and Claude for Android cannot run an export. On Team and Enterprise plans, members see the button only after an owner enables member exports.